An operations lead at a catering firm, Gwen, is setting up shortcuts in Anthropic's email-agent demo from the claude-agent-sdk-demos repository. Her first idea is one all-purpose button that can mail anyone about anything, and she wonders whether that is the intended design.

The best practices in the demo's action-creator skill point the other way. Action templates, the TypeScript files behind one-click chat buttons, should be tailored to the user's actual vendors, customers, teams and processes. Names should describe the specific operation, so a generic name like "send-email" is the thing to avoid; `send-payment-reminder-to-acme.ts` is the style the skill shows. The skill also asks for rich parameter schemas, in which each input that changes between runs has a clear type and a description:

```typescript
daysOld: {
  type: "number",
  description: "Number of days old",
  default: 30
}
```

Following this guidance, Gwen would have a separate named template for each recurring task with her real suppliers.